A budget dashboard at a brewery group on Claude Enterprise has so far only displayed each employee's Claude cap. Now the finance team wants buttons on it: raise a brewer's cap, remove a special cap, accept or reject someone's request for more. The developer needs to know whether the existing credential is enough.

In the Spend Limits API, the scope that an Enterprise Admin API key needs depends on the HTTP method. `GET` endpoints require `read:spend_limits`, which is what the display has been using. `POST` and `DELETE` endpoints require `write:spend_limits`, and every new button is one of those:

- Set a per-user override: `POST /v1/organizations/spend_limits`
- Clear it: `DELETE /v1/organizations/spend_limits/{spend_limit_id}`
- Approve: `POST /v1/organizations/spend_limit_increase_requests/{id}/approve`
- Deny: `POST /v1/organizations/spend_limit_increase_requests/{id}/deny`

A dashboard that both shows and changes limits needs both scopes. The primary owner selects scopes when creating the key in claude.ai.